Consider two workspaces, one created in August 2026 and one created in October 2026. Anthropic handles and keeps the October workspace's prompts and outputs on AWS infrastructure. The August workspace predates the cutoff of September 18, 2026, 00:00 UTC, so its content might be processed and stored somewhere other than AWS. This creation-date rule belongs to Claude Platform on AWS, where Anthropic runs Claude and you reach it through your AWS account. For the treatment of both content and metadata, read Anthropic's data use policies.